**`claude-sonnet-4-5` → `claude-sonnet-5-5`, right?**

*Most of the older Sonnet IDs in our migration sheet map to 5.5, so I filled in the same thing here.*

Change that row: the recommended replacement for Claude Sonnet 4.5 is `claude-sonnet-5-6`, and the Claude Sonnet 5.6 migration guide covers the move. Anthropic deprecated Claude Sonnet 4.5 on September 30, 2026 and retired it on November 30, 2026 on the platforms that it operates, which include the Claude API. Both of the model's IDs were part of that retirement, so search your code for each:

```text
claude-sonnet-4-5-20250929  ->  claude-sonnet-5-6
claude-sonnet-4-5           ->  claude-sonnet-5-6
```

Partner-operated platforms, such as Amazon Bedrock, set their own retirement schedules.